The head of operations at a hotel group wants to pause every local add-on in Claude Desktop for all staff accounts while her team reviews them, including the ones already approved. Removing entries one by one seems slow.

The Block all control fits. It makes desktop extensions, the local MCP servers that members install in Claude Desktop, stop working for accounts in the organization, including extensions on the allowlist. It is available on Enterprise plans only, is in beta, and needs Claude Desktop 4.29.0 or later. An Owner sets it, or a member whose custom role has **Owner access**.

In **Organization settings > Connectors**, that person turns on the **Limit the desktop extensions that your team can install on their desktop.** toggle, selects **Block all desktop extensions**, and then selects **Block all** in the **Block all desktop extensions?** dialog.